Family historians type ancestors' names into a genealogy site that uses the Claude API to interpret old parish records. When a record gives no birthplace, the assistant sometimes supplies a plausible village anyway. The developer has been deleting those answers by hand.

A change to the prompt addresses this closer to the cause: explicitly give Claude permission to admit uncertainty. Invented details like these are hallucinations, meaning text that is factually wrong or inconsistent with the given context. Allowing Claude to say "I don't know" is one of the basic strategies against them, and it can drastically reduce false information.

```text
Interpret this parish record. If it does not show a detail the user asks about, or you are unsure, say "I don't know."
```

The permission lowers the rate of false statements but does not bring it to zero, so critical details still need validation.